**Q: Developers on my team can pass plugins, subagents and MCP servers to Claude Code straight from the command line. I added a block to the repo's `.claude/settings.json`, or at least I was about to. Is that the right place?**

The setting you want is `disableSideloadFlags`, and the project file is the wrong place for it. `disableSideloadFlags` makes Claude Code reject the CLI flags that sideload plugins, subagents, and MCP servers, and it can only go in managed settings, the ones your organization deploys.

If an app such as Xcode still needs to pass an MCP server to Claude Code while `disableSideloadFlags` is on, the managed-only key `allowedMcpConfigFlagServers` lets it do so.